A small agency's only engineer, Fatima, has a crowded week: check a contractor's code, sketch a new service for a client, and be ready if the production site goes down. Three skills in Anthropic's knowledge-work engineering plugin (`anthropics/knowledge-work-plugins`) match those jobs; skills are domain knowledge Claude uses automatically when relevant. For the contractor's work, `code-review` reviews code for bugs, security issues, performance and maintainability. For the new service, `system-design` helps design systems and services, covering architecture diagrams, API design and data modeling. Should the site fail, `incident-response` triages and manages production incidents, with status updates, runbooks and postmortems. Fatima does not invoke these by slash command, since they apply when her request calls for them.